**Q: How is a policy-monitor report supposed to end, and are the closing options always the same?**

The `policy-monitor` skill in the privacy-legal plugin of Anthropic's claude-for-legal repository tells Claude to close with a next-steps decision tree, a set of options defined in the `## Outputs` section of the plugin's CLAUDE.md configuration file. Five branches are the default: draft the X, escalate, get more facts, watch and wait, and something else. The options are not fixed. The skill calls the defaults "a starting point, not a lock-in" and has Claude customize them to what it just produced. Choosing among them is left to the attorney: "The tree is the output; the lawyer picks."